**The `step_3_status` check**

`step_3_status` is a field in `waypoints/02_protocol_metadata.json` that Step 4 of the clinical-trial-protocol skill (Anthropic's life-sciences repository) tells Claude to read first. Its value must be "completed", and the files `waypoints/02_protocol_foundation.md` (Sections 1-5) and `waypoints/03_protocol_intervention.md` (Sections 6-7) must exist. If Step 3 is not complete, Claude is to show this error and exit:

```
Error: Step 3 must be completed before Phase 4.
Phase 3 status: [current status]

Please complete Step 3 first to generate intervention details (Sections 6-7).
```